**`science`**

`science` is the `product` value for Claude Science in `GET /v1/organizations/analytics/user_cost_report`, a legacy cost report available to Claude Enterprise organizations. It appears when rows are grouped with `group_by[]=product`. The value does not necessarily capture the Claude Science plugin: use of that plugin in chat and Cowork can be reported under `chat`, `cowork` or `chat_cowork_unified` instead.